"I'll click through everything now and fix my answers later," says an admin at a chain of climbing gyms. His company uses Claude inside a vendor's staff-training tool, applied from that vendor's link, and has just been approved by Anthropic.

That plan is risky in the Verification Portal, Anthropic's site for applying to programs. During setup of Enterprise Frontier Safeguards (EFS), which is in beta, some choices can't be undone by the company itself. Three named examples are linking another of the company's organizations, selecting **Customer use**, and accepting the terms. Because these are examples, other choices may behave the same way.

He should settle each one first: decide which organizations to link, check how each is used against the setup guide's definitions of internal use and customer use, and read what getting access changes before accepting the terms.